The tooling lead for a technical writing group wants to see how far Claude's document edits get, from being received to being applied, and hopes to build matching charts for slides and email.

For Word, where `agent.surface` is `doc`, Office agents emit document-edit funnel events that track the edit lifecycle. They arrive as span events, timestamped markers on spans, at a custom OpenTelemetry collector, which Claude Enterprise organizations and Amazon Bedrock, Google Vertex AI or gateway deployments can configure:

- `office_agent.doc_edit_received_total`
- `office_agent.doc_edit_parsed_total`
- `office_agent.doc_edit_applied_total`
- `office_agent.doc_proposed_edit_reviewed_total`

Counting each event gives him the funnel. The matching charts aren't possible in the same form, because PowerPoint (`slide`) and Outlook (`mail`) have no surface-specific attributes or events beyond the common schema. For those he relies on shared spans such as `agent.tool_execution`.